A freelance translator named Aiko has received a warning about her use of Claude and believes it is a mistake. Her brother, meanwhile, was asked to confirm who he is, and a friend who deleted his account now wants to sign up again. All three have been searching under billing and login topics without luck.

Account and enforcement matters like these belong to the Safeguards collection of the Claude Help Center. Aiko needs "Safeguards warnings and appeals". Her brother's question is covered in "Identity verification on Claude". The friend who wants to return should read "Creating a new account after deletion".

The three articles appear together in the collection's list at https://support.claude.com/en/collections/4078535-safeguards, so one link serves all of them.